At a nonprofit's online strategy day, two co-hosts want to drop in on whichever small group they choose, though neither is assigned to one. The nonprofit's developer has to work out which interface allows this.

According to the Zoom plugin's breakout rooms example, co-hosts typically get the Assistant role in the Zoom Windows Meeting SDK. Its interface is `IBOAssistant`, and it lets a user join any breakout room without an assignment. The developer calls `JoinBO(roomId)` with the ID of the chosen room, and `LeaveBO()` to leave the current one. Each returns a bool for success. The example checks the assistant pointer for null before either call.

```cpp
void JoinAnyRoom(IBOAssistant* assistant, const zchar_t* roomId) {
    if (!assistant) return;
    bool success = assistant->JoinBO(roomId);
    std::cout << "[BO] Join room: " << (success ? "OK" : "FAILED") << std::endl;
}

void LeaveCurrentRoom(IBOAssistant* assistant) {
    if (!assistant) return;
    bool success = assistant->LeaveBO();
    std::cout << "[BO] Leave room: " << (success ? "OK" : "FAILED") << std::endl;
}
```